Should a first test set hold eight questions or three hundred? A developer building a Claude-powered advice app for hobby beekeepers has argued both sides with the app's founder.

The `/claude-api build-eval` workflow aims for fifteen to a hundred inputs in a first eval, where an eval means example inputs that the app is run on and graded against. Each end of the range guards against a different failure. With fewer than fifteen, a single flaky case swings the score. Well past a hundred, the founder won't actually review them all, which defeats the sign-off in which the owner approves the inputs.

Starting with forty questions fits the range, and the set can always be grown later. One caveat applies: if repeated rounds of tuning (hill-climbing) are already planned, the set is also sized against the change to be detected.